**Q: After we pushed an MDM policy limiting `allowedProviders` to our LLM gateway, a colleague's Cowork session on her own machine got refused. She's signed in to claude.ai in Desktop. What happened?**

With Desktop signed in to claude.ai, a Cowork session running directly on the user's machine counts as `"anthropic"` for the `allowedProviders` setting. If an MDM policy or managed settings file omits `"anthropic"` from that list, the session is refused. A gateway-only list of `["customEndpoint"]`, which keeps local Claude Code sessions on the gateway at `ANTHROPIC_BASE_URL` (Claude Code v2.1.285 or later), omits it.

Adding `"anthropic"` to the list allows her Cowork session, but it has a side effect: the list then also allows sessions sent to Anthropic directly, so it no longer allows only your gateway.